Before her automation touches anything, a site reliability engineer at a music streaming startup wants two answers. Is Claude currently blocking unlisted addresses for the organization? If her first edit goes wrong, can an admin still repair it?

Both answers are in the `enforcement` field that the IP allowlist endpoints of the Claude Admin API (beta) return, for example from `GET /v1/organizations/ip_allowlist`. With the allowlist on, the field looks like this:

```json
{
  "type": "enabled",
  "admin_access": { "type": "any_address" }
}
```

With it off, `enforcement` is `{ "type": "disabled" }`.

She should check `admin_access` before her first write to confirm a way back in. It shows where admins or owners can open the settings page. The value `any_address` means from any address, if the page is available to the organization, which she should test from outside the list. The value `listed_addresses_only` means only from a listed address.